A sales operations analyst notices reps copying text out of company systems and pasting it into Claude by hand, even though the company linked several of its tools to Claude Enterprise. She wants to know which links anyone uses. Those links are connectors, and connector use is one of the signals in Claude Enterprise analytics. It is a depth signal, the kind that measures how much members rely on Claude, and it shows which of the organization's tools matter and how much Claude acts inside them. When connector use is low, the thing to examine is the connector scope chosen for the rollout: does it allow connectors to create value in members' workflows? She brings the number and the reps' copy-and-paste habit to the admin as a reason to review that scope, not as proof that it is wrong.